Cyclists snap a picture of a noisy drivetrain, and a bike-repair app is supposed to explain the fix. The product designer has two hopes: that the photo comes back with the worn part circled, and that the app recognizes components launched last month.

Claude Fable 5 handles the first half of the photo idea. It accepts text and images as input, so the picture can go in with the rider's question. Its output is text only, so it describes the part in words, and any circle has to be drawn by the app itself.

For recent components, the date to know is January 2026. That is both Claude Fable 5's training data cutoff and its reliable knowledge cutoff, meaning the date through which its knowledge is most extensive and reliable. Details of parts released later should be included in the request.